**Managing Members with the Users Endpoints of Anthropic's Organization API**

Anthropic's organization API includes a group of Users endpoints for working with the members of an organization. The group has four operations, named List Users, Get User, Update User and Remove User, and every one of them lives under the path `/v1/organizations/users`.

List Users is the only operation that addresses the bare path. A request to `GET /v1/organizations/users` lists the organization's members. The other three operations concern one member at a time, so their paths end in a `{user_id}` segment, a placeholder for the ID of the user in question. Because those three share the same path, the HTTP method is what tells them apart:

```
GET    /v1/organizations/users             List Users
GET    /v1/organizations/users/{user_id}   Get User
POST   /v1/organizations/users/{user_id}   Update User
DELETE /v1/organizations/users/{user_id}   Remove User
```

With `GET`, the path performs Get User, which retrieves a member of the organization by user ID. With `POST`, it performs Update User, whose job is to update a member's organization role. With `DELETE`, it performs Remove User, which takes the member out of the organization.

Remove User carries a condition. When the target user is the only member the organization has, the request fails with the error `cannot_remove_last_member`.